**I'm new to administering Claude Enterprise, so I want to confirm before I try this on a colleague. If I sign her out through the Admin API, she's still in our organization and can just log back in, correct?**

Correct. The beta Admin API call `POST /v1/organizations/users/{user_id}/sign_out`, announced in Anthropic's Claude changelog on Nov 5, 2026, doesn't remove the member. Your colleague stays in the Claude Enterprise organization and can sign in again right away. What she loses are her current sign-in sessions and trusted devices on every browser and device, plus her OAuth tokens for your organization. Because she can return immediately, the call doesn't work as a lockout.